# How the Compliance API records a repository's life in Claude Code Review

An organization adds repositories to its org-level Claude Code Review configuration, changes their settings and removes them. The Compliance API activity feed, `GET /v1/compliance/activities`, records each of these steps with its own activity type. All three types carry `config_id`, `repo_name` and `repo_owner`.

**Joining.** A `claude_code_review_repository_added` activity appears when a repository is added to the org-level configuration. Its `config_id` is the ID of the repository configuration, `repo_owner` is the GitHub org or user that owns the repository, and `trigger_mode` says when code review is triggered.

**Changing.** A `claude_code_review_repository_updated` activity appears when the repository configuration is updated. On this type, `trigger_mode` is optional and holds the updated trigger mode. The optional `status` field is `"active"` or `"disabled"` and describes the configuration after the change. It is absent when the change did not set a status, so a missing `status` tells you nothing about whether the configuration is active.

The update activity also reports the review level, in `review_level` for the level now set and `previous_review_level` for the level before the change:

| Value | Level name |
|---|---|
| `"low"` | Quick |
| `"medium"` | Standard |
| `"high"` | Deep |

An absent `review_level` means the repository has no level set. It then uses the organization-wide level, which is reported as `review_level` on the `claude_code_review_config_updated` activity, or Standard if none is set there either.

**Leaving.** A `claude_code_review_repository_removed` activity appears when the repository is removed from the org-level configuration. Its `config_id` names the deleted repository configuration, and `repo_name` and `repo_owner` hold the values they had at deletion time.